**Unexpected rows in a chart of simulator actions**

After charting what Claude does in the iOS Simulator from Claude Desktop, an analyst named Owen finds two puzzling rows. One is labeled "unknown", and the other is an "attach" step that never shows up among Claude's requests.

Both are normal values of `sdk_host.action` on Claude Code's OpenTelemetry event `claude_code.host.mobile_simulator.action` (Claude Code v2.1.213 or later). The attribute names the simulator action, such as `"tap"`.

The value is `"unknown"` for some invalid calls, for example a call that names two devices. The `"attach"` action can come from Claude Desktop itself: when it connects to a simulator for a `launch` call that needs the user's approval, it can also record an `"attach"` that Claude didn't request.

Owen should therefore avoid treating every event as a request from Claude when he totals the actions.